**Q: Two things I want my Claude Code plugin's hooks to do: wave through harmless commands really quickly, and run files past a security scanner. How would scripts handle those?**

Both appear in the plugin-dev hook migration guide as jobs for command hooks, meaning hooks that run a shell script. For a very fast check, the script matches the Bash command against the regex `^(ls|pwd|echo)$` and runs `exit 0` for those safe commands:

```bash
command=$(echo "$input" | jq -r '.tool_input.command')

if [[ "$command" =~ ^(ls|pwd|echo)$ ]]; then
  exit 0  # Safe commands
fi
```

For external tool integration, the script runs the scanner on the file. If the exit status is nonzero, it prints the scan result to stderr and runs `exit 2`:

```bash
file_path=$(echo "$input" | jq -r '.tool_input.file_path')
scan_result=$(security-scanner "$file_path")

if [ "$?" -ne 0 ]; then
  echo "Security scan failed: $scan_result" >&2
  exit 2
fi
```